**First time auditing groups in Claude Enterprise. What data should I collect before anything else?**

*My manager asked who has powerful access through groups. I have an Admin API key but no idea where to begin.*

Start with an inventory of the groups themselves. List them with the Admin API, which takes the `read:rbac_groups` scope (the read-only `read:org_audit` scope also works), and write down three fields for each group: `id`, `name` and `role_ids`.

The `role_ids` field tells you which roles a group carries, and that is how you pick out the groups with sensitive roles for closer review. To see what an unfamiliar role grants, call `GET /v1/organizations/rbac_roles/{rbac_role_id}/permissions`. The `id` is what you later pass when fetching a chosen group's members.